Among the tools behind an orchestra's rehearsal planner is one that cancels hall bookings. The developer has connected Claude over an encrypted path into the private network and asks which part of the setup governs who may actually invoke such a tool.

In an MCP tunnel on Claude Platform (research preview), that role belongs to OAuth on each Model Context Protocol (MCP) server. It is one of three independent layers. Outer mTLS with IP validation keeps unauthorized clients from reaching the tunnel. Inner TLS keeps intermediaries from inspecting payloads. OAuth handles the remaining case: traffic that is already authenticated to the tunnel making unauthorized use of MCP tools.

Neither TLS layer covers that case, and configuring OAuth is the customer's responsibility. The developer therefore sets it up on the booking server and on every other MCP server that the tunnel exposes.